An editor at a trade magazine asks one assistant to check a long feature claim by claim and then double-check its verdicts. He suspects that the later claims get a lighter look than the first ones, and he cannot tell whether the second pass really happened.

A dynamic workflow in Claude Code, which needs CLI v2.1.154 or later, addresses both worries. Claude writes the plan as a JavaScript orchestration script, so it lives in code instead of a model's context window (the text a model holds at one time). Three results follow. Every item gets the same treatment. Verification runs because the script says so. A single run can coordinate dozens to hundreds of agents.

The price is paid in tokens, because many subagents use substantially more of them than a single-agent session does.